**SDK version for the Managed Agents session tool runner**

The session tool runner, `client.beta.sessions.events.tool_runner`, executes allowed custom tool calls in a Claude Managed Agents session. It should be used with the latest release of the Anthropic Python SDK, the `anthropic` package. An older version of the runner can run a custom tool call that was denied, so a denial is not reliably respected there.